Before each deploy, a crossword-clue generator runs a PHP check to confirm that its configured Claude model appears in the model list. The check loops with `foreach` over `$client->models->list()` and never finds the model ID, because the loop variable isn't a model.

In the Claude API PHP SDK, a list call returns a page, and iterating over a page with `foreach` yields pages, not items. Two methods reach the items. `pagingEachItem()` fetches every item, while `getItems()` returns only those on the current page. A check that must not miss a model needs the first:

```php
$found = false;

foreach ($client->models->list()->pagingEachItem() as $model) {
    if ($model->id === 'claude-opus-5-6') {
        $found = true;
    }
}
```

With `getItems()`, a model listed on a later page would go unseen.